Halfway through wiring a mobile app to her company's feature-switch service, Amara forgets how the client library is supposed to be set up. Her usual move is to open a browser and hunt through help pages, and she tends to lose her place in the code when she does.

Her company uses Spotify Confidence, so the Confidence plugin for Claude Code offers another route. Besides its tools for managing feature flags, the plugin lets users search Confidence documentation and SDK integration guides without leaving their workflow. An SDK, or software development kit, is the library that an app uses to talk to a platform. The plugin connects to the Confidence platform via MCP servers, and the search is among the things that connection provides. Amara can look up the integration guide from Claude Code and continue with the file she had open.